**I tell Claude to open every helper script in my Agent Skill before using it. Good habit?**

*I figured Claude needs to see the code to do the job properly.*

For most utility scripts, that is the wrong default. Anthropic's authoring guidance for Agent Skills (instruction packages built around a `SKILL.md` file) prefers execution: have Claude run the script, because running it is more reliable and more efficient than reading it. Claude can execute a bundled script without loading its contents into context, so the code does not take up room in the context window that it shares with the conversation.

An instruction such as "Run `analyze_form.py` to extract fields" is enough for a typical utility. Reading a script as reference is the exception, meant for complex logic that Claude needs to look at.